**Q: A six-month cadence for the MCP spec sounds fine on paper, but will anyone check whether it works? Could the release managers just tweak the rules if it doesn't?**

A check is built in. SEP-3398, the Model Context Protocol (MCP) release cycle proposal accepted on 2026-10-14, has the release managers publish a retrospective after the first release made under the process. It covers five topics: queue wait times, readiness at soft freeze (the point 2.5 months before release when review closes and scope is frozen), SDK beta availability, emergency changes, and manager workload during the two months when cycles overlap.

Substantive changes to the release process have to follow the SEP workflow, so release managers can't make them informally.